**Three tools named for an agent, its status and its activity**

Three of the 13 tools in one Claude marketplace plugin carry the word "agent" in their names. One has no suffix, one ends in "status" and one ends in "activity". The plugin is Firecrawl, which can be added to Claude to search and extract web data, and the identifiers in full are:

- `firecrawl_agent`
- `firecrawl_agent_status`
- `firecrawl_agent_activity`